Testing whether AI could scale its programs to more people without compromising coaching quality was Wondr Health's aim, in the account of Elli Rader. Rader is Chief Revenue Officer at the firm Wondr brought in for the work, a company that moves enterprise AI from pilot to production and uses Claude for its own operations before it deploys anything for a client. That AI-native engineering firm is Blank Metal.